**Q: Our dashboard prints the advice our Claude Opus 4.8 setup gets from the advisor tool. Can we keep doing that once the main model is Claude Fable 5.2?**

No. The advisor tool, which is in beta, pairs an executor (the model running your request) with an advisor model that gives it advice. A Claude Opus 4.8 executor can use an advisor that returns plaintext, such as Claude Opus 4.8 itself.

A Claude Fable 5.2 executor accepts only Claude Fable 5.2 or Claude Mythos 5.2 as advisor, and any other choice returns a 400 error. Both return advice encrypted in an `advisor_redacted_result` block, whose text your client can't read. Remove the code that depends on that text, and set the advisor's `model` to `claude-fable-5-2` or `claude-mythos-5-2`.